Three AWS credential values go into a curl request that updates a Managed Agents session on Claude Platform on AWS: the access key ID, the secret access key and the session token. The first two travel together in `--user "$AWS_ACCESS_KEY_ID:$AWS_SECRET_ACCESS_KEY"` for SigV4 signing. The third, `$AWS_SESSION_TOKEN`, is sent as an HTTP header of its own. In the beta Update Session call (`POST /v1/sessions/{session_id}`), that header is written `-H "x-amz-security-token: $AWS_SESSION_TOKEN"`.